**Q: I asked about my tasks for the first time with Anthropic's productivity plugin, and a dashboard.html file showed up in my folder. Where did that come from?**

The plugin's task-management skill calls for it. On the first interaction with tasks, the skill instructs Claude to check whether `dashboard.html` exists in the current working directory. If it is missing, Claude is to copy it there from this path:

```
${CLAUDE_PLUGIN_ROOT}/skills/dashboard.html
```

After that, Claude is told to inform you with the message: "I've added the dashboard. Run `/productivity:start` to set up the full system." The file is a visual dashboard for managing tasks and memory, and `/productivity:start` is the command that sets up the full system.